A small studio builds a desktop assistant that renames and sorts design files by operating the screen. The first request has a one-sentence prompt, yet it counts more than four thousand input tokens.

The overhead comes from declaring the computer use toolset. With default members, `computer_toolset_20260801` adds about 4,500 input tokens to a request: about 4,590 on Claude Sonnet 5 and about 4,520 on the other supported models. Those tokens pay for the member tool definitions and the tool use system prompt.

Turning off the `zoom` member through `configs` removes about 410 of them:

```json
{
  "type": "computer_toolset_20260801",
  "configs": {
    "zoom": { "enabled": false }
  }
}
```

Zoom lets Claude inspect a region at full resolution, which helps with very small targets, so the studio should weigh that against the saving. The response `usage` gives the exact count.